The comps-analysis skill in anthropics/financial-services lists optional operating metrics that Claude can add to a comparable company analysis based on industry or purpose. It suggests both quarterly and LTM (last twelve months) figures if seasonality matters, Free Cash Flow (FCF) for capital-intensive or SaaS businesses, and FCF Margin for cash generation efficiency. It also suggests Net Income for mature, profitable companies, Operating Income for businesses with varying D&A (depreciation and amortization), CapEx metrics for asset-heavy industries, Rule of 40 specifically for SaaS, and FCF Conversion for advanced quality of earnings analysis.